The workflow for adding or optimizing Claude API prompt caching in existing code has five steps:

1. Trace where `system`, `tools` and `messages` are constructed, and identify every input that flows into them.
2. Classify each input by stability.
3. Check that rendered order matches stability order.
4. Place breakpoints (`cache_control` markers) at stability boundaries.
5. Audit for silent invalidators, meaning inputs that change the prefix without being noticed.